The Anthropic TypeScript SDK (`@anthropic-ai/sdk`), the client library for the Claude API, supports several server and edge runtimes. Its supported list includes:

- Node.js 20 LTS or later, limited to versions that have not reached end of life (non-EOL)
- Deno v1.28.0 or higher
- Bun 1.0 or later
- Nitro v2.6 or greater
- Cloudflare Workers
- Vercel Edge Runtime

The last two entries carry no stated minimum version.